The Templates tag in the Zoom Meetings API consists of two operations that share the path `/users/{userId}/meeting_templates`. With GET, `listMeetingTemplates` lists meeting templates. With POST, `meetingTemplateCreate` creates a meeting template from an existing meeting. The Meetings reference in the Zoom plugin for Claude, part of anthropics/knowledge-work-plugins, records both against the base URL `https://api.zoom.us/v2`.

```text
GET  /users/{userId}/meeting_templates  listMeetingTemplates
POST /users/{userId}/meeting_templates  meetingTemplateCreate
```